**Untrusted input and powerful tools in Claude Managed Agents (beta)**

Two terms frame the risk of an agent that reads outside text. *Untrusted input* is text that a person outside your team is able to write: webpages, search results, support tickets, emails, repository files, uploads, MCP server results, custom tool results that carry outside text, and end-user messages that you relay. *Powerful tools* are `bash`, `write`, `edit`, `web_fetch`, `web_search`, MCP tools and custom tools that write or send data, and every tool that uses a credential. The two interact because untrusted text can instruct the agent to use a powerful tool it holds. Each pairing has its own remedy.

When tickets, emails or uploads meet `bash` with a credential, swap `bash` for a custom tool, run by your application, that does one thing. An agent that cannot give up `bash` should have it on the `always_ask` permission policy, which holds each call until it is approved.

Webpages and search results are a concern for an agent that can also write files or change records. Turn the web tools off, or restrict them to sites you operate or trust.

MCP results and repository files call for care when the agent holds MCP tools that write. Enable only the tools the job requires. Put `always_ask` on a writing MCP tool if its changes cannot be undone, or if text in a tool result should not be enough to trigger it.

A memory store carries risk across sessions. Its default attachment is `read_write`, and later sessions treat the saved text as trusted memory. For an agent that reads any untrusted input, attach the store as `read_only` unless writing is required.